`claude-opus-5-6`, the model ID of Claude Opus 5.6, comes with two points to check in Microsoft Foundry. First, the model has a data retention requirement that you should review before you deploy it. Second, it is available only as Hosted on Anthropic, meaning inference runs on Anthropic infrastructure. Anyone who needs Azure hosting or a US Data Zone deployment should pick a Claude model that is hosted on Azure instead.